Halfway through a long data-cleaning job for a museum's collection catalogue, the agent turns out to need a library from PyPI, but its container blocks package registries. The developer changes the setup to permit them and is puzzled that the running job stays blocked.

This is how Claude Managed Agents treats changes to an environment, the template that agent containers are started from. An environment is updated with `POST /v1/environments/{id}`, and the changes reach only new containers. A session that already exists keeps the config it started with.

The update was still the right call: under `limited` networking, `allow_package_managers: true` is what permits PyPI, npm and similar registries. To benefit from it, the developer creates a new session against the updated environment. Tightening a network policy follows the same rule, so existing sessions retain their earlier access.